A request to remove something from a corporate practice profile is not supposed to end in deletion under Anthropic's corporate-legal plugin, part of the claude-for-legal repository on GitHub. Claude's instruction is to mark the item `[Not configured]` and then describe to the user what this means for how the plugin behaves. The rule against ever deleting a profile section is one of the guardrails in the `/corporate-legal:customize` skill.